**Two CAs are listed under Certificates after our switch. How do I pick the one to kill on our Claude Enterprise MCP tunnel?**

Pick it by elimination, and only after the tool call test passes on the certificate authority (CA) that setup added. Follow the procedure for revoking an unused certificate: print the CA fingerprint of every install of the tunnel, stopped ones included, and add any old CA that a proxy might still serve. An Owner compares your list with the unrevoked CAs under **Certificates**. The old CA is the one missing from your list, and the Owner revokes it. If each CA is on your list, revoke nothing. Requests fail immediately on any install that still uses a revoked CA. For research preview tunnels, release 3.0.0 or later is required.